**How slow is the end-to-end eval in the Claude Cookbook RAG notebook?**

In one recorded run of the Claude Cookbook's retrieval augmented generation (RAG) guide, published July 2, 2024, the progress log showed roughly 5 to 6.5 seconds per question on a set of 100 questions. That run used Claude 3 Haiku to generate answers and Claude 3.5 Sonnet to judge them. After 30 questions the log read:

```
Processed 30/100 questions. Current Accuracy: 0.6000
```

That 0.6000 was a running figure partway through, not the final score, and absolute values will differ on current models. Running the evaluations in full can hit rate limits depending on your usage tier, and you can skip the full end-to-end evaluation to conserve tokens.